"Something sturdy for a toddler's room, under two meters wide," types a customer of a furniture-rental site. Claude interprets the sentence, and the page displays matching items from the site's own inventory and nothing else. The developer worries that the free-text box alone makes the feature wide open.

On Claude Platform, an offering is promptable only when both the instructions and the output are open-ended. Output counts as limited when end customers (your own customers) get only what the product allows, such as listings from your catalog or answers about their own bookings. A shopping assistant where people ask in their own words but see only your listings is therefore non-promptable, and the rental search follows the same pattern as long as the product enforces that limit. The label matters when you offer Enterprise Frontier Safeguards (EFS) or, on certain models, zero data retention (ZDR).